**Troubleshooting: surprises after upgrading Anthropic's TypeScript AWS package to 0.8.0 or 0.9.0**

These entries apply to the AWS package (`packages/aws-sdk`) in Anthropic's TypeScript SDK repository, `anthropic-sdk-typescript`.

*Symptom: new spans show up in your traces, or requests carry trace context headers that your code never added.*

Version 0.8.0, released on 2026-10-14, added native support for OpenTelemetry tracing. When your app registers a global tracer provider, the upgraded SDK creates spans with that provider, and those spans are exported together with your other traces. The global propagator also supplies trace context headers for requests. There are two ways to switch this off. One is an option passed to the client:

```ts
openTelemetry: false
```

The other is an environment variable:

```sh
export ANTHROPIC_OPEN_TELEMETRY=false
```

*Symptom: an `AnthropicError` is thrown as soon as code touches `actionURLs`.*

This behavior was introduced deliberately in version 0.9.0 on 2026-10-20. Reading `actionURLs` on `userProfiles`, or on `beta.userProfiles`, began to throw because the AWS gateway doesn't serve it. Moving between the beta and non-beta forms doesn't help, since both were covered. Remove the read from code that runs through the AWS package.

*Symptom: the project's version of `@anthropic-ai/sdk` no longer satisfies the AWS package.*

The same 0.9.0 release started requiring `@anthropic-ai/sdk` 0.136.0 or later. Check which version the project installs, and raise it to at least 0.136.0 when you move the AWS package to 0.9.0.